**Confused beginner here. Once I have the secret for my Managed Agents webhook, where does it go in my Python code? And can I look it up again later if I forget?**

Save it right away: the `whsec_`-prefixed signing secret is shown once, when you create the endpoint in the Console under Manage -> Webhooks. That page supports secret rotation, but don't count on viewing the original value again.

The secret doesn't need to appear in your code. Put it in the `ANTHROPIC_WEBHOOK_SIGNING_KEY` environment variable and build the Python SDK client with no extra arguments:

```python
import anthropic

client = anthropic.Anthropic()  # reads ANTHROPIC_WEBHOOK_SIGNING_KEY from env
```

`client.beta.webhooks.unwrap()` then uses that secret to verify the HMAC signature on each delivery from Anthropic.